`ToolsPreset` is the preset tools configuration in the Python Agent SDK for using Claude Code's default tool set. It is declared as a `TypedDict`, so its value is a dictionary with fixed keys. The `type` key must be `"preset"`, and the `preset` key must be `"claude_code"`. No other values are defined for either key.

```python
class ToolsPreset(TypedDict):
    type: Literal["preset"]
    preset: Literal["claude_code"]
```